**Q: Coming from the Python SDK to PHP. I used to scan tool results for errors mid-loop, so what's the PHP method for fetching them?**

PHP has no equivalent at present. The beta tool runner in Claude's PHP SDK does not currently expose tool results before it appends them to the conversation. Left to its defaults, it catches any exception thrown from a tool's `run` closure and sends it to Claude as a tool result with `is_error: true`, so Claude can respond to the failure.

When you need to inspect that error content or replace it, use the manual `pushMessages()` pattern, the same one PHP uses for modifying tool results. If you only want to know why a tool failed, catch and log the exception inside the closure, since the PHP SDK doesn't log it.